A mobile game studio runs an agent that fixes bugs in its code. The team's procedures for building and releasing change along with the code, and the engineers want those instructions stored beside it instead of uploaded somewhere separate.

Claude Managed Agents can load skills, reusable packages of workflows and best practices, straight from a codebase. When a session mounts a repository through the `github_repository` resource, the platform scans the `.claude/skills` directory at the repository's root at session start. Each skill found there becomes available to the agent.

The studio commits a file such as `.claude/skills/release-checklist/SKILL.md` and mounts the repository when starting a session. This route is the alternative to attaching skills through the agent's `skills` array. It works in cloud sandboxes only, since self-hosted sandboxes don't support `github_repository` resources.